**Leave the stop call to the sandbox**

In self-hosted Claude Managed Agents (beta), a sandbox started for one claimed work item owns that item's stop call. A Python host that merely claims the work and starts a container for it therefore has to configure its poller to match that arrangement. It does so by passing `auto_stop=False` to `client.beta.environments.work.poller()`, next to the `environment_id` and `environment_key` arguments.